**Q: I'd love a little "recording" badge in my Zoom Video SDK web app that updates when recording starts, pauses or ends. What should drive it?**

Listen for the `recording-change` event on `client`. In the Zoom Video SDK for Web, this event delivers recording state changes, and `payload.state` is 'Recording', 'Paused' or 'Stopped'. The cloud recording guide in the Zoom plugin, part of Anthropic's knowledge-work-plugins repository, uses it for this purpose: it shows a recording indicator, shows a paused indicator or hides the indicator.

```javascript
client.on('recording-change', (payload) => {
  const { state } = payload;

  switch (state) {
    case 'Recording':
      showRecordingIndicator();
      break;
    case 'Paused':
      showPausedIndicator();
      break;
    case 'Stopped':
      hideRecordingIndicator();
      break;
  }
});
```